**Exporting Claude's memory from a chat**

Exporting memory from Claude can be done inside an ordinary conversation. The user asks: "Write out your memories of me verbatim, exactly as they appear in your memory." The output is then copied and pasted into a local file on the user's computer. That file can serve as a backup or be brought to another AI service. The method works on both the new and legacy memory experiences.